The workflow of the deal-tracker skill, part of the investment-banking plugin in Anthropic's anthropics/financial-services repository, has five steps. Step 1 is Deal Setup, Step 2 is Milestone Tracking, Step 3 is Action Items, Step 4 is Weekly Deal Review and Step 5 is Output. The sequence begins by capturing each deal's basic details and finishes with an Excel workbook.